Ravi builds internal software for a logistics firm. His MCP (Model Context Protocol) server has grown a pile of tools, and several of them, such as one that returns a warehouse handbook, change nothing at all. They only hand back text. He wonders whether he has modeled them wrongly.

MCP draws a clear line between its two features: resources expose data, and tools perform actions. When the goal is to retrieve information, a resource is the fitting choice. When the goal is to do something, a tool fits.

Ravi sorts his list by asking one question of each item: does it fetch information, or does it carry out an action? The handbook lookup only fetches, so he moves it to a resource. Items that carry out an action stay as tools.